An online furniture retailer is moving its product-question chatbot from a direct Anthropic account to billing through AWS. The developer changes the base URL, keeps the key he created months ago at platform.claude.com, and cannot get a request through.

That old key is the obstacle. Keys made in the standard Claude Console are for first-party API access, and the Claude Platform on AWS endpoint does not work with them. For this offering, API keys are both created and managed in the AWS Console, and the Claude Console plays no part in that. He opens the AWS Console, goes to **Claude Platform on AWS → API keys**, clicks **Generate a key**, and copies the value. He then sets it as `ANTHROPIC_AWS_API_KEY` or passes it to the SDK client when creating it.